Rafael is a financial analyst building a monthly expense workbook from a template. He is stuck on details: applying several formatting steps to one value, hiding a block when it does not apply, repeating rows properly, deciding where formulas belong and adding up the results.

His template is written in Carbone, a declarative templating language, and the Carbone Skill in the Claude plugin marketplace lists each of these topics. According to its listing, the skill covers formatter chaining, conditional show/hide blocks, two-row loop declarations and spreadsheet formula placement. It also covers aggregation functions, which the listing gives as an example of enterprise features. Rafael can install the Carbone Skill and bring Claude each problem in turn, starting with a prompt the listing suggests: "How do I use conditional formatting in a Carbone XLSX template?"